**Q: I come from printmaking and I'm new to generative art. Am I right to think of the different seeds in the algorithmic-art skill as something like prints pulled from one plate?**

Yes, that is the comparison the skill itself makes. The algorithmic-art skill in Anthropic's anthropics/skills repository says that exploring variations "is like creating a series of prints from the same plate". The algorithm plays the part of the plate and stays consistent. The seed is the number that sets the algorithm's randomness, and according to the skill each seed reveals different facets of the algorithm's potential. Because the artifact is interactive, users discover their own favorites by exploring the seed space, moving between seeds with the artifact's navigation buttons.